**We run Claude Code through Amazon Bedrock. A colleague says Code Mode works there now. Is that true?**

Your colleague is right, provided that you're on a recent enough version. Anthropic first announced Code Mode, the experimental opt-in in which Claude writes JavaScript to call tools, in a changelog entry dated November 12, 2026. A December 10 update to that entry said that Code Mode also works through cloud providers such as Amazon Bedrock, Google Cloud's Agent Platform, and Microsoft Foundry. Using it through those providers takes Claude Code version 2.1.331 or later, which is newer than the 2.1.323 minimum in the original announcement. Anthropic points to the Code Mode requirements for more details.